Suppose an agent's tool loop already has its own request code, and you want it to stop uploading the whole conversation to the Claude Messages API on each turn. No helper object is required. Add two things to each call: the beta name `message-threads-2026-08-12` (in an SDK's `betas` list, or as the `anthropic-beta` header from cURL) and the `thread` request field. In exchange, storing the full conversation and resending it when the server copy is lost become your job. This is the manual way to use message threads (beta), and in Python it runs through `client.beta.messages.create`.